`Cask 'claude-code' is unavailable: No Cask with this name exists` is a Homebrew error seen with Claude Code, and updating Homebrew fixes it. A cask is the Homebrew package named in the message. `Cask 'claude-code@latest' is not installed` calls for a different step, which is upgrading the cask that was actually installed.